No request is ever forwarded without a decider, the external process that must allow it. When that process dies, meaning its stream ends, waiting requests receive 503 and the proxy exits. A broken protocol, whichever direction it occurs in, has the same result: the link is killed, pending and later requests all get 503, and shutdown follows. A malformed frame counts, as does a verdict whose id nothing is waiting on, or this body request sent twice for one id:

```json
{"t":"verdict","id":7,"action":"need_body","max":1048576}
```

This is the failure handling of srt-proxy in Anthropic's Sandbox Runtime.